**Four commands, not five**

*I'm writing the command dispatcher for Claude's text editor tool from an old blog post. It lists five commands, including `undo_edit`. Is that list still right?*

That list describes the tool before April 29, 2025. On that date `text_editor_20250429`, the release made for Claude 4, removed `undo_edit` and kept every other capability. The four commands carried over from the original version were `view`, `create`, `str_replace` and `insert`.

The July 28, 2025 version, `text_editor_20250728`, did not bring `undo_edit` back, so a dispatcher for either version needs only those four branches. To be able to restore a file, have your application copy it before Claude edits it, and keep the backup directory outside the directories that Claude can edit.